Before a negotiation, a contracts lawyer wants to see what liability positions his practice took on several recent vendor engagements, each stored in its own folder. In the corporate-legal plugin of Anthropic's claude-for-legal repository, two conditions must both hold for a skill to read across those folders.

First, the `Cross-matter context:` flag in the practice-level CLAUDE.md must be `on`; it is `off` by default. Second, he must ask explicitly. The matter-workspace skill gives this example of such a request: "compare our position on liability caps across the last five vendor matters". Turning the flag on does not by itself widen what gets loaded. Even when it is `on`, the default is to load only the active matter, the one named on the `Active matter:` line, unless the user asks for a cross-matter view.